# How to connect your secret store to the Linked billing refresh sample

Anthropic's full refresh sample for Linked billing (Claude Platform OAuth, Beta Service) has no storage of its own. In Python, you fill in two functions that read and write a customer's tokens by connection ID:

```python
def load_tokens(connection_id: str) -> ConnectionTokens:
    """Reads the connection's newest tokens from your secret store."""
    raise NotImplementedError("Read the tokens from your secret store.")


def save_tokens(connection_id: str, tokens: ConnectionTokens) -> None:
    """Writes the connection's newest tokens to your secret store."""
    raise NotImplementedError("Write the tokens to your secret store.")
```

`ConnectionTokens` holds `refresh_token`, `access_token`, `expires_at`, `refresh_expires_at`, `on_hold` and `hold_reason`. The functions are `loadTokens()` and `saveTokens()` in TypeScript, Go, Java and PHP, and `LoadTokens()` and `SaveTokens()` in C#.

**Handle a failed write as a storage problem.** When the refresh succeeded and only the write failed, the sample retries the write without refreshing again. If `refresh_connection()` then fails with `RefreshOnHoldError`, store the tokens in the error's `new_tokens` (`newTokens` in TypeScript, Java and PHP; `NewTokens` in C# and Go).

**Don't repeat the refresh to get another copy.** The token in your store has already been replaced. Its first resend within 30 seconds is meant for a lost answer: it returns a new pair and revokes the earlier one. It gets `invalid_grant` instead if that token was under 30 seconds old when replaced, and so does any later resend in the window, although the connection stays. After 30 seconds, a resend ends the connection.

**Add the remaining pieces.** Supply a lock that all replicas share. Write the wait and resend for a `429` or a `503` refusal (a `503` with a `retry-after` header and top-level `"type": "error"`), which the sample only reports as an error. After a lost refresh, pause other customers' refreshes on every replica.